**`--allow-tools` in `claude plugin eval`**

`--allow-tools <tools...>` grants tools beyond the read-only set during `claude plugin eval` runs in Claude Code v2.1.269 or later. Examples are `Bash`, `Write`, and `Edit`, or the pattern `"mcp__plugin_<plugin>_<server>__*"` for the tools of a plugin's MCP server. Put the eval target before this option, or the target can be read as a tool name.

```bash
claude plugin eval formatter --allow-tools Bash Write Edit
```